**Scheduled cloud runs need no allowlist entry**

An admin who collects addresses may wonder what to enter for the nightly runs of a scheduled deployment in Claude Managed Agents (beta). If those sessions use a cloud environment, there is nothing to add, just as for a cloud session started any other way. The reason lies in the reach of IP allowlisting (beta; for Managed Agents, first-party Claude API only), which covers your requests and not the agents. Their network access still has to be limited on its own.